A UX researcher has finished a task with the agent in Anthropic's computer-use-best-practices demo, found in the claude-quickstarts repository. The final summary surprised him, and he wants to look back at the instructions the model received and the images it worked from.

The demo includes a trajectory viewer, an app for stepping through a past run. It is launched with:

```bash
python -m streamlit run dev_ui/trajectory_viewer/app.py
```

Runs are chosen in the sidebar, and the demo's `first-run` skill, which guides a new user's first run, says to pick the newest one. Expanding the **System prompt** section shows exactly what the model was told. Scrolling through the turns shows each screenshot inline, so he can see what the model saw.